Tonight's comparison at a language-learning app company shows a gap, and the engineer is unsure whether to fetch again or escalate.

In the daily Security posture check, which compares Claude Compliance API Activity Feed activities stored in a SIEM with the Security posture endpoint's results, two decision table rows call for fetching again:

- Row 10: `attestation` is present, and you have no stored activity for the control, or only ones older than `attested_at`.
- Row 11: `status` is `failed`, `current_value` is `null`, and the newest stored activity is absent or its value is not `control_failed`.

Read the Activity Feed again, since it can deliver late. If nothing arrives within 15 days, the reach of the daily re-read of the feed, store and flag a placeholder, a stand-in record for the missing activity. On your first run for the organization, store the placeholder at once, with no review.